Each morning, a developer working on a beekeeping records app opens her `.env` file, finds the server key by eye and pastes it into her shell. Today she dropped a character.

Her agent runs on the quickstart stack for self-hosted Claude Managed Agents, and two commands replace the copying. She runs them from the directory that holds `.env`:

```bash
export ANTHROPIC_BASE_URL=http://127.0.0.1:8400
export ANTHROPIC_API_KEY=$(grep '^CMA_SERVER__API_KEY=' .env | cut -d= -f2)
```

The first line gives the SDK and the `ant` CLI the server's address. The second extracts the server API key from the `CMA_SERVER__API_KEY` entry. Because Claude Code and `docker compose` read the same variables, she keeps both out of this terminal.

If the app later moves to Kubernetes, she sets the same two variables for that deployment and keeps its port-forward running.